`[]anthropic.AnthropicBeta` is the type of the `Betas` field on `BetaMessageNewParams` in the Anthropic Go SDK, the field that opts a Claude API request into beta features. A string literal works as an element, for example `"compact-2026-01-12"` for compaction or `"context-management-2025-06-27"` for the clearing edits. The context-management beta can also be written as the typed constant `anthropic.AnthropicBetaContextManagement2025_06_27`.

```go
Betas: []anthropic.AnthropicBeta{"compact-2026-01-12"},
Betas: []anthropic.AnthropicBeta{"context-management-2025-06-27"},
Betas: []anthropic.AnthropicBeta{anthropic.AnthropicBetaContextManagement2025_06_27},
```